pwiz-ai is the repository that holds all the AI context for Skyline, the MacCoss Lab's open source protein analysis software. Brendan MacLean keeps it separate from the codebase so that it applies across all branches and time points. The repository is itself an open source artifact. Anthropic's article on MacLean's work describes it as context that belongs to the project, not any one contributor, and that outlasts everyone who built it.